**Questions and answers: pH, host and sequence flags in Binder Gauntlet**

These answers follow the developability reference of the Binder Gauntlet skill in Anthropic's anthropics/life-sciences repository, which covers de novo miniprotein binders.

*At what pH is charge calculated?*
Net charge is given at pH 7.4, along with the pI (isoelectric point). The tool is biopython ProtParam, or Henderson–Hasselbalch with standard pKas.

*Why count histidines?*
Binding can be pH-sensitive, and both tumour and endosomal pH are acidic, so the His count is reported for the whole binder and for the interface.

*Which bond is vulnerable to acid?*
D-P is listed as acid-labile, with cleavage at low pH.

*Does an N-glycosylation sequon always matter?*
The sequon N-X-[S/T] (X ≠ P) matters only if the protein is ever expressed in eukaryotic hosts. Claude reports it regardless.

*Will an E. coli product keep its first methionine?*
Met stays unless residue 2 is small, meaning G, A, S, C, T, P or V. This affects the product's actual N-terminus. A separate N-terminal flag covers Q or E at position 1, which can form pyro-Glu.

*Is every methionine an oxidation risk?*
A buried Met is low risk. The flag applies to M and W, and to exposed H and C, when side-chain relative SASA (solvent-accessible surface area) is above about 20%.

*What else makes cysteine a concern?*
An odd Cys count, or an unpaired Cys in the model, indicates free cysteine, which is flagged for scrambling and dimerisation.

*How are repetitive stretches treated?*
A run of 4 or more consecutive identical or same-charge residues, or SEG-style low complexity, is a flag for expression and non-specific binding.